An astronomy club's volunteer loops over a list of night-sky objects, calling Claude for each newsletter blurb and waiting on every reply. She wants one short Python file that hands over the whole list and exits.

The Message Batches API does that, asynchronously and at 50% of standard prices. A full submission with the Anthropic Python SDK needs three imports, a client and one `create` call. The two types live in different modules:

```python
import anthropic
from anthropic.types.message_create_params import MessageCreateParamsNonStreaming
from anthropic.types.messages.batch_create_params import Request

client = anthropic.Anthropic()

message_batch = client.messages.batches.create(
    requests=[
        Request(
            custom_id="request-1",
            params=MessageCreateParamsNonStreaming(
                model="claude-opus-5-6",
                max_tokens=16000,
                messages=[{"role": "user", "content": "Describe the Orion Nebula"}]
            )
        ),
    ]
)
print(message_batch.id)
```

Every further object gets its own `Request` in the list. The printed ID is what she uses later to poll the batch and collect the blurbs.